**Two Compliance Access Keys, one session ID: the first key gets the remote transcript and the second gets 404. Surely a permissions problem would be a different error?**

Not on this endpoint. The Claude Compliance API's remote session messages endpoint, for Claude Enterprise organizations, returns 404 Not Found when the session belongs to an organization that the calling key cannot read. Since your first key retrieves the transcript, check which organizations the second key covers.

The same status has three other causes: the session is still `pending`, it has been deleted, or it never existed. A 404 alone therefore doesn't tell you that the ID is mistyped, and your error handling shouldn't report it as "invalid session ID".